An operations engineer sees connections to her team's MCP server staying open for the entire length of a job whenever the job pauses to ask the user something.

The cause is `tasks/result` in the experimental tasks feature of the Model Context Protocol `2025-11-25` specification, which SEP-2663 (created 2026-04-27) calls a blocking trap. On seeing `input_required`, a client had to call `tasks/result` prematurely so the server had an SSE stream for sending elicitation or sampling requests. That call then blocked until the whole operation finished. The result was long-lived persistent connections that many clients and servers did not want to implement. The pattern also conflicts with SEP-2260, which disallows unsolicited server-to-client requests, so the SSE reasoning behind the blocking no longer applies. The Tasks Extension removes the method. Her team should consult the current MCP specification and changelog when migrating.